**Q: New to this. I don't know which substitute models to list for refusals. Is there an automatic choice, and does it guarantee an answer?**

There is an automatic choice, but no guarantee. In the beta Claude Messages API, `fallbacks` is the opt-in server-side retry used when the requested model declines for policy reasons. Setting it to the string `"default"` requests the requested model's server-defined default fallback configuration:

```json
{"fallbacks": "default"}
```

On a model that doesn't support fallbacks, the request runs on the requested model alone, so a declined request stays declined. That differs from sending an explicit list of fallback models, which returns a 400 error on such a model.